**`chatAdvancedFileAnalysisEnabled`**

`chatAdvancedFileAnalysisEnabled` allows Claude to execute code in the advanced file analysis sandbox, an isolated local VM, during Chat in Claude Desktop on third-party (3P). The code can work on attached files and, for a conversation inside a project, on files in that project's folders. The key defaults to off and does nothing unless Chat is enabled. It controls this only where `desktopHome` is unset and Unified Claude, which combines chats and tasks, is off.